**How to Read a Tool-Calling Response from the Claude API**

These steps use a response from the Claude Cookbook tutorial on Programmatic Tool Calling (November 24, 2025). The tutorial uses Python 3.11 or higher and the Anthropic Python SDK >= 0.72, and it displays each message with its own helper utility:

```python
from dotenv import load_dotenv
from utils.visualize import visualize
load_dotenv()
MODEL = "claude-sonnet-4-6"
viz = visualize(auto_show=True)
```

The response examined here is the budget-check step of the regular tool calling run, in which the model calls tools directly instead of through code.

1. **Check the stop reason.** A value of `tool_use` means that Claude wants tools to be run. The budget-check step stopped with `tool_use`. The text-only analysis that came afterwards stopped with `end_turn`.

2. **Count the content blocks.** One assistant message can carry several tool requests. Here `claude-sonnet-4-6` returned seven blocks: a sentence of text first, then six tool use blocks for `get_custom_budget`.

3. **Read the name and ID of each tool use block.** All six blocks named the same tool, and each had a unique ID beginning with `toolu_`. The first was `toolu_013oegKwjvToLwEW1daDD8av` and the second was `toolu_0162W4Ycr9FcVVED65exjAj4`.

4. **Look at the caller.** The visualizer showed `Caller: model (direct)` for all six, as it did for every call in the regular run. That label says the model issued the call itself.

5. **Inspect the input.** The arguments appear as JSON. The first block carried:

```json
{
  "user_id": "ENG001"
}
```

The other five blocks had the same shape, each with a different employee ID as the `user_id` value.